**"It has our job number, so is it safe?"**

No. Suppose your application started a crawl through a custom tool on the Claude Messages API, told Claude that job 58 was still running, and now has output labeled with that same number. The label shows which piece of work the text belongs to, and the text remains tool output. With async tools, this delayed `tool_result` block is a late result, and every late result must be handled as untrusted whether or not it repeats the job ID.